**Q: On `pause_turn`, I've been appending a user message that says "continue". Is that what the Claude orchestration mode example does too?**

It adds no user message at all. The subagent loop in this Python Claude API example appends the response content as an assistant message and goes straight to the next request:

```python
messages.append({"role": "assistant", "content": response.content})
if response.stop_reason == "pause_turn":
    continue
```

The `continue` here is the Python statement, which jumps to the next pass of `for _ in range(MAX_SUBAGENT_TURNS)`. The following request is sent with the assistant message last in `messages`.

Note the accounting: a paused response consumes one of the `MAX_SUBAGENT_TURNS` iterations just as a tool round does, leaving the subagent fewer turns to finish.